**Q: I stopped dictating in Claude Whiteboards and nothing happened on the board. Doesn't it send automatically when the mic turns off?**

It doesn't. Stopping dictation and sending are separate actions in Claude Whiteboards, which is in beta. When you stop, your words stay in the chat box until you send them.

The full sequence starts with selecting the microphone next to the send button in the chat box. When you've finished speaking, select the microphone again or press Escape. Then select the send button or press Return, and the dictated text goes to Claude. In your case, the text should still be in the box waiting for that last step.